Last year Yuki, an organization owner at a licensing board, replaced the tenant-wide link to a document search service with her own version under the same name. She no longer wants to maintain it and wonders what her staff will have once it is gone.

In Claude for Government, that link is a connector to the service's MCP server. Clicking the remove button next to it on the **Connectors** card deletes it, and it is withdrawn from every product when the change takes effect. Because Yuki's entry took priority over an inherited connector with the same name, the inherited one then applies again. If she wants her members to receive neither version, she keeps a same-named connector at her level with no products selected under **Apply to**, which works unless a level above has locked the card.